Three minutes after editing an organization policy, an engineer on a weather-alert chatbot reruns Terraform and sees the same "permitted customer" failure. She wonders whether her edit was wrong or simply hasn't landed.

She is preparing Google Cloud for customer-owned storage, the Enterprise Frontier Safeguards (EFS, in beta) feature that holds Sealed Safety Data in her own bucket. Timing may explain it, since a policy change can need up to 15 minutes to take effect. While waiting, she can check three things.

First, every address in the policy needs the `serviceAccount:` prefix:

```
serviceAccount:anthropic-efs-verify@anthropic-storage-us.iam.gserviceaccount.com
```

Second, `constraints/iam.managed.allowedPolicyMembers` lists single accounts, so all of them go there: Anthropic's seven EFS service accounts plus the project's own Cloud Storage service agent. Third, each constraint that applies to the project has to be changed, which includes `constraints/iam.allowedPolicyMemberDomains` if it also applies.